A Claude Code setup can improve itself over time, Anthropic wrote in May 2026. At the end of a session, a script can review what happened and suggest changes to the CLAUDE.md context files before the details fade. At the beginning, another can pull in team-specific context so that developers get the setup suited to their module without configuring it by hand. Anthropic considers this continuous improvement more valuable than merely blocking mistakes. The scripts are hooks, specifically a stop hook and a start hook.